**Reusing one set of instructions across requests and people**

You might want the directions you wrote for a recurring task to take effect each time that task comes up, and to work the same way for colleagues you pass them to. Claude supports this by comparing each request with a description attached to the instructions and applying them when the two match. The package that behaves this way, for its author and for everyone it has been shared with, is a custom skill: a folder with a `SKILL.md` file, written once.